# How third-party work is submitted under the Claude for Financial Advisors CLA

The Individual Contributor License Agreement v2.2 (the CLA) for Claude for Financial Advisors, Anthropic's plugin of Claude Cowork workflows for advisors, gives a procedure for work that a contributor did not create. According to the project's README, the repository is not accepting contributions, so the steps below describe what the agreement's terms call for.

1. **Keep it apart.** Section 7 (Third-Party Work) permits a contributor to send Anthropic, PBC work that is not their original creation, submitted separately from any Contribution. The agreement uses "Contribution" for original work of authorship that a contributor intentionally submits for inclusion in, or documentation of, products Anthropic, PBC owns or manages.

2. **Say where it came from.** The contributor identifies the complete details of the work's source.

3. **Disclose the restrictions.** Complete details are also required for any license or other restriction that the contributor is personally aware of. Related patents, trademarks, and license agreements are given as examples, and the list is not limited to them.

4. **Label it.** The work has to be conspicuously marked with this wording, which holds a placeholder for the third party's name:

```
Submitted on behalf of a third-party: [named here]
```

5. **Report later discoveries.** Section 8 (Notification) commits the contributor to notifying Anthropic, PBC on becoming aware of any facts or circumstances that would make their representations in the agreement inaccurate in any respect. One such representation, in Section 5, is that each Contribution is the contributor's original creation. A contributor who learns that a Contribution was not their original creation would therefore have to give notice.